Setting up a Zoom Phone call queue involves creating it, adding members and assigning numbers; later an app might list queues, fetch a queue's recordings or delete one. Shared line groups can be updated or deleted, and their policy settings added or updated. Auto receptionists can be listed, retrieved one at a time, and have their policy updated. The classic OAuth scopes reference in the partner-built Zoom plugin for Claude ties all of these APIs to `phone:master`, the scope for viewing and managing all sub accounts' Zoom Phone information.